**Q: What options appear under the permission policy for an agent's bash or edit tool in the Anthropic Terraform provider, and do they carry extra settings?**

Three options appear, and none lists extra settings. In the `anthropic_beta_agents` data source, `permission_policy` is the permission policy for tool execution. For both the `bash` and `edit` tool configs in `agent_toolset_20260401`, it has three read-only nested attributes: `always_allow`, `always_ask` and `auto`. Each is of type Attributes, and the schema shows no fields under any of them. The policy is a nested object rather than a String value. Full paths follow the pattern `items.tools.agent_toolset_20260401.configs.bash.permission_policy.always_ask`, with `edit` in place of `bash` for the edit tool. The provider, `anthropics/anthropic`, is in public beta.